Any path outside the server's root directory should be rejected before a Model Context Protocol (MCP) resource handler reads from disk. This applies when a variable matched from a resource URI template ends up being used as a filesystem path. According to the SDK v2 Node/TypeScript guide in the mcp-builder skill from anthropics/skills, the way to prepare that check is to resolve the path first with `realpath`.